Warehouse storage agreements pass through a logistics app that shows managers a summary written by Claude. After complaints about length, the developer demanded shorter output, and a liability cap disappeared from one summary. Managers also notice that some summaries open with fees and others with dates, so they never know where to look.

Two success criteria for legal summarization describe these complaints. Conciseness means condensing the legal document to its essential points without losing important details, so a shorter text that drops the liability cap does not qualify. Consistency applies when multiple documents are summarized: the model should keep the same structure and approach in each summary.

The developer writes both definitions into the review process and checks several summaries together, since consistency concerns more than one document. Claude can follow a predetermined format, so the developer also fixes a heading order and lists the details that must stay.